`aws bedrock put-account-data-retention` acts on a platform's AWS account in one Region per call. Its `--mode aws_review` option gives the retention mode, and its `--region` option picks the Region where that mode is set.

```bash
aws bedrock put-account-data-retention --mode aws_review --region us-east-1
```

A platform is a company that serves Claude to its own end customers through Amazon Bedrock. If it serves Claude Fable models or Claude Opus 5.6 from several Regions to end customers without Enterprise Frontier Safeguards (EFS), it repeats the command with each Region's name.